**`AuthenticateWithMessageLoop`**

`AuthenticateWithMessageLoop`, from the Windows Meeting SDK example in the Zoom plugin (anthropics/knowledge-work-plugins), stores the JWT in `AuthContext.jwt_token` and calls `SDKAuth`, returning false unless the result is `SDKERR_SUCCESS`. It then pumps Windows messages while awaiting the callback, gives up after 30 seconds measured with `std::chrono::steady_clock`, and sleeps 100 milliseconds per pass to avoid CPU spinning.

```cpp
AuthContext context;
context.jwt_token = jwt;
if (authService->SDKAuth(context) != SDKERR_SUCCESS) {
    return false;
}
auto startTime = std::chrono::steady_clock::now();
while (!g_authenticated && !g_exit) {
    MSG msg;
    while (PeekMessage(&msg, NULL, 0, 0, PM_REMOVE)) {
        TranslateMessage(&msg);
        DispatchMessage(&msg);
    }
    auto elapsed = std::chrono::duration_cast<std::chrono::seconds>(
        std::chrono::steady_clock::now() - startTime).count();
    if (elapsed >= 30) {
        std::cerr << "Authentication timeout" << std::endl;
        return false;
    }
    std::this_thread::sleep_for(std::chrono::milliseconds(100));
}
```